Moving a personal Claude account to a Team or Enterprise organization lets a joining user bring much of their work directly into the organization's workspace, with no data export needed. Two limits apply. Not everything moves, and the move is possible only if the personal account and the organization use the same email address.